`X-Snowflake-Authorization-Token-Type` is an optional header on Snowflake SQL API v2 requests that states what kind of token is being sent. The snowflake-api skill's reference in Anthropic's claude-tag-plugins repository lists three accepted values for it. When the header is omitted, Snowflake infers the type from the token.

```
X-Snowflake-Authorization-Token-Type: KEYPAIR_JWT | OAUTH | PROGRAMMATIC_ACCESS_TOKEN
```